**Q: I get the idea of splitting work between big and small Claude models, but what does it look like concretely? An example would really help.**

The Claude Cookbook cost optimization guide (August 9, 2026) decomposes auto insurance claim adjudication on the Claude API into fact gathering and a decision. Five Haiku subagents collect the facts:

1. Loss details
2. Policy and exclusions
3. Claim history
4. The fraud record
5. The payout

A single Sonnet call then reads those findings against a rule card, a set of decision rules condensed from the underwriting manual, and outputs a recommended action. The mechanical gathering goes to the cheapest tier, and the judgment step goes to the bigger model, which works from the rule card instead of the full manual.